**A Claude plugin for KYC parsing and rules-grid evaluation**

Parsing know-your-customer (KYC) documents and evaluating the result against a rules grid are the two operational workflows covered by one plugin in the Claude marketplace. Each workflow has its own skill: `kyc-doc-parse` for turning documents into structured fields, and `kyc-rules` for applying the grid. The plugin that packages both skills is called Operations, and its listing is found at claude.com/marketplace/plugins/operations-anthropics.